When a tool's input schema is written as JSON text, a Go program can pass it to the Anthropic Go SDK as a byte slice instead of generating it from struct tags. The schema below describes an object with one required string property, `city`, and `handler` is the function that runs the tool.

```go
schemaBytes := []byte(`{"type": "object", "properties": {"city": {"type": "string", "description": "The city name"}}, "required": ["city"]}`)

weatherTool, err := toolrunner.NewBetaToolFromBytes(
	"get_weather",
	"Get current weather for a city",
	schemaBytes,
	handler,
)
```

The constructor for this case is `NewBetaToolFromBytes` in the `toolrunner` package, and it hands back two values, the tool and an error.